Under 6 hours per model change is the time in which one eval (evaluation) system gave signals on quality, cost, latency, errors and tokens. Real user projects were the material it was built from, and it was both replayable and driven by rubrics. These claims come from the description of "Evals for taste: Hill-climbing a slide-generation agent", a session of Code w/ Claude 2026.